**Once I've learned one method in the Anthropic C# SDK, do the rest work alike? And does the typing fence me in to documented features?**

They share one shape. You build an instance of a `Params` class, pass it to the matching client method, and the Claude API's response is deserialized into an instance of a C# class. `client.Messages.Create`, for example, takes `MessageCreateParams` and returns `Task<Message>`:

```csharp
MessageCreateParams parameters = new()
{
    MaxTokens = 1024,
    Messages = [new UserMessageParam { Content = "Hello, Claude" }],
    Model = Model.ClaudeOpus5_6,
};

var message = await client.Messages.Create(parameters);
```

Binary-response methods such as `client.Files.Download` differ on the return side: they give an unparsed `HttpResponse`.

As for the typing, it targets the documented API, yet the SDK can also work with parts of the API that are undocumented or not yet supported.